**Q: I'm new to managing Anthropic resources with Terraform. Can I look up the telemetry destinations in my organization from a configuration?**

Yes. The Anthropic Terraform provider includes a data source named `anthropic_telemetry_destinations`, which returns telemetry destinations in a read-only attribute list called `items`. A telemetry destination is a registered OTLP/HTTP endpoint that the API delivers traces to. The provider's only official address is `anthropics/anthropic`, and `terraform init` installs it from the Terraform Registry. It is in public beta, so Anthropic warns that breaking changes may require updates to your configuration.

```hcl
terraform {
  required_providers {
    anthropic = {
      source = "anthropics/anthropic"
    }
  }
}

data "anthropic_telemetry_destinations" "all" {}

output "destination_ids" {
  value = data.anthropic_telemetry_destinations.all.items[*].id
}
```